**Write transactions on the Infor M3 server**

The Infor M3 server exposes transactions that change business data. They can add, change and delete customer orders, and they can create, hold, split, reschedule and delete work orders. Others approve and change purchase orders, change item prices, confirm pick lists and release orders. The ERP connector file of the Claude for Manufacturing plugin says that the plugin's skills never call any of them.